**Giving Claude Code web scraping and search abilities**

A developer who wants a Claude Code agent to scrape pages, run Google searches, pull structured data out of websites and use MCP tools for data collection can get all four from one plugin in the Claude marketplace. These abilities come from the web infrastructure of Bright Data, which the plugin integrates into Claude Code. The plugin carries the same name as that provider: it is listed as Bright Data.